A high school chemistry teacher made a lab-schedule tracker in Claude Cowork in September 2026. A colleague warned him that things made in Cowork get frozen and have to be republished before any change, so he has been putting off a fix to the Thursday slots.

The warning doesn't apply to his tracker by date. Artifacts made in Cowork on or after August 19, 2026 work like any other Claude artifact, so he can fix the slots the way he would in any artifact. His colleague was describing live artifacts, which are those made in Cowork before August 19, 2026 and which can't be edited in place. One exception exists: organizations that use customer-managed encryption keys (CMEK), zero data retention (ZDR), or a HIPAA-ready configuration keep using live artifacts.